`suspicious.note` is a field on a variant in the hillclimb state schema (v2), where a variant is one of the versions being compared in an eval. The hillclimb report surfaces it as a WARNING badge, and hovering over the badge shows the note. The flag does not exclude anything: the variant remains in the report's tables and charts.